**How do I print the languages I can choose from in the Zoom plugin's Windows transcription example?**

Call `GetAvailableLanguages()` on the `TranscriptionManager`, the wrapper class defined in the Zoom Video SDK for Windows live transcription example (partner-built Zoom plugin, anthropics/knowledge-work-plugins repository). It returns a vector of `ILiveTranscriptionLanguage*`, which it fills from the SDK helper's `getAvailableSpokenLanguages()`. Loop over the result and print each entry's ID with `getLTTLanguageID()` and its name with `getLTTLanguageName()`:

```cpp
auto languages = transcriptionManager->GetAvailableLanguages();
for (auto lang : languages) {
    std::wcout << lang->getLTTLanguageID() << L": " 
               << lang->getLTTLanguageName() << std::endl;
}
```

Each output line shows the ID, a colon and the language name.